An events organizer who codes on the side built a helper that checks the weather and the headlines before each meetup. Her script runs the first lookup it finds in a reply, and the headlines never get fetched.

The cause is parallel tool calling. Claude Sonnet 5.5 with adaptive thinking (`thinking={"type": "adaptive"}`, where the model may think before requesting tools) can ask for several independent tools in one Claude API response. In the Claude Cookbook example, it reasoned that London weather and outdoor tech news were unrelated, so it could fetch both at once, and it returned two `tool_use` blocks, `weather` and `news`. A tool loop therefore has to execute every `tool_use` block in the turn. With the Anthropic Python SDK and her own `weather` and `news` functions:

```python
tool_use_blocks = [block for block in response.content if block.type == "tool_use"]
for tool_use_block in tool_use_blocks:
    if tool_use_block.name == "weather":
        tool_result = weather(tool_use_block.input["location"])
    elif tool_use_block.name == "news":
        tool_result = news(tool_use_block.input["topic"])
```